Two engineers on a film subtitling tool disagree. One insists that anything returned to Claude after a tool call must be JSON. The other wants to send back a plain sentence when streamed arguments turn out to be garbage.

On the Claude API, the `content` of a tool result does not have to be JSON, so the first engineer's rule is too strong. A wrapper is still worth using when fine-grained tool streaming (`eager_input_streaming`, which skips server-side validation) yields unparseable input:

```json
{
  "INVALID_JSON": "<the unparseable input you received>"
}
```

Placing the raw string under that one key tells Claude unambiguously that the app received invalid JSON, and it keeps the original text available for debugging. The team serializes the object with a JSON library and sends it as `content` with `is_error` set to `true`, except for a strict tool call whose block stays open, which is left out of the next request.